`title` and `citations` are two further fields that a `document` content block can carry when it references a file in the Claude Files API. `title` is a string that names the document, such as "Q4 Report". Setting `citations` to `{ enabled: true }` turns on citations for that document. Both sit at the same level as `source`, as this TypeScript block for a Messages API request shows, where `uploaded.id` is the file's ID:

```typescript
{
  type: "document",
  source: { type: "file", file_id: uploaded.id },
  title: "Q4 Report",
  citations: { enabled: true },
}
```